Missing channels in a manual export can be caused by a loop that quits once a page has fewer items than requested. With the beta Claude Tag API for Claude Enterprise organizations, that test is wrong, because a channel page can be partly filled or completely empty with further pages still to come. The end of the list is marked by the lack of a cursor, so the value to check is `next_page`, not the item count.